Connectors on a claude.ai account are MCP servers that you connect once, at claude.ai/customize/connectors. In a Claude project, they are the source of the MCP tools that cloud threads have. A cloud thread is a task that Claude starts from the project conversation and runs as a cloud session, so it doesn't have MCP servers installed only on your machine. Projects are in public beta on Pro, Max, Ultra, Team, and Enterprise plans.